**No per-route copy of the proxy settings**

Tuning a Claude Enterprise MCP tunnel's proxy for a newly routed MCP server also affects the servers routed before it, because one set of proxy settings serves every route. Keep the values those servers depend on. While editing, treat a name like `upstream.allowed_ips` as a path through nested keys: `allowed_ips` sits inside its parent. Do not start a second parent block when one is present; reuse the existing `upstream` key.